Logs from a dozen vendors flow into one pipeline at a stock-photo agency, all reshaped into a common open schema so that a single set of rules can page the on-call engineer. A developer wants sign-offs on the company's Claude security settings treated the same way, so that a risky change raises an alert.

The Compliance API, once enabled, lets security tools read the changes recorded by the Security posture page in claude.ai Organization settings. These events are Activity Feed activities, written when someone attests to a control (records how the organization stands on it), changes an attestation, or clears one. They can drive alerts on risky changes, and they can be mapped to the Open Cybersecurity Schema Framework (OCSF) for normalization. The developer reads them with a Compliance Access Key holding `read:compliance_activities` or `read:org_audit`, maps them to OCSF, and writes alert rules on top.